Suppose a team wants five services scanned for vulnerabilities and three shared libraries read only as background. In Claude Security (beta, Enterprise plans), the services would be in scope, so findings get reported, and the libraries would be context only, so Claude reads them while scanning without reporting findings in them. That project is full, because the cap of eight repositories includes both types. The team makes these choices on the project's Resources tab.